**A faster first token without a lower bill**

By default, each turn of an agentic task on the Claude API sends the full conversation again. Removing that resend shortens the time to first token, but it saves no money, as the entire conversation is still read by the model. The beta feature that does this is message threads. Savings continue to come from prompt caching, so every request in a thread should still carry `cache_control`.